**I'm trying to reconstruct where each of our Claude artifacts has lived over time. Will the compliance feed give me every folder change, even in private folders?**

It covers moves regardless of sharing, but it may miss some departures. The Compliance API (`GET /v1/compliance/activities`) has a `claude_artifact_moved` activity for an artifact moved into a folder, out of a folder or between folders. It applies whether the owner or someone else made the move, and whether or not a folder is shared.

The gap involves side effects. When an artifact leaves its folder as part of another event, such as the artifact's own deletion or the erasure of an account, that might not be recorded as a move. A history built only from `claude_artifact_moved` can therefore lack an artifact's exit from a folder.